**The Patsnap IP Plugin: An Overview**

The Patsnap IP Plugin is a Claude marketplace plugin made by Patsnap for intellectual property (IP) work. Its purpose is to put patent search, analytics and IP intelligence inside an AI assistant. The listing names prior art, freedom-to-operate (FTO) research and patent landscapes among its uses, and it makes one claim about evidence: "Every finding traceable to its source."

In the marketplace the plugin appears under three categories: Legal, Law and Reference docs. Its developer tier is Verified. That label concerns who built the plugin, since Verified plugins come from developers whose identity Anthropic has verified.

The package has two kinds of component. The first is a single connector, called Patsnap IP, which connects to connect.patsnap.com. The second is a set of seven skills, each written for a particular kind of patent task:

- competitive-patent-analysis
- ip-eou-investigation
- ip-fto-search
- ip-innovation-harvesting
- ip-novelty-search
- ip-portfolio-analysis
- patent-search-report-reviewer

The last skill in the list starts from work that has already been done. The patent-search-report-reviewer skill reviews and quality-checks existing reports, and it covers patent search reports, novelty and inventive-step reports, FTO reports, EoU reports and invalidity search reports. EoU is the abbreviation that also appears in the name of ip-eou-investigation, the skill for finding third-party products that may use one's own patents. A review looks at matters such as the search terms and queries that a report used, the references that it selected and the original evidence behind it.